Organization settings > Data and Privacy is where a Claude Enterprise organization configures its retention periods. Owners and Primary Owners can set either the chat retention period or the retention period for all data there. According to Anthropic's Claude changelog entry of December 8, 2026, these two periods now also decide when most Claude Cowork scheduled task runs are deleted: runs follow the chat period, or the all-data period if that is shorter.